**The warning shown before installing any Claude Code plugin**

"Plugins can run code on your computer, with access to your files and shell." Claude Code opens its trust warning with that sentence on each plugin's details pane under the **Discover** and **Marketplaces** tabs of `/plugin`. The text goes on to state that Anthropic neither controls the MCP servers, files, or other software included nor can verify their behavior. Its wording doesn't vary by marketplace. An organization that wants its own text added after the warning sets `pluginTrustMessage` in managed settings.